**Do Zoom Events file uploads go under the event's path, like `/zoom_events/events/{eventId}/...`?**

No. The file paths contain no `{eventId}`. The Events reference in the partner-built Zoom plugin, part of Anthropic's knowledge-work-plugins repository, lists three operations under the Files tag of the Zoom Events API, and every one is a POST:

```
POST /zoom_events/files
POST /zoom_events/files/multipart
POST /zoom_events/files/multipart/upload
```

The first, `uploadEventFile`, uploads an events file. The second, `uploadMultipartEventFile`, uploads events multipart files. The third initiates and completes the multipart file upload. All three paths begin with `/zoom_events/files`.